# Briefing: what must match and what may differ in run1-toml parity

In the first dogfood run of anthropics/code-migration-kit-with-claude-code, the Python package toml 0.10.2 was ported to TypeScript, and parity meant the port behaving like the Python original. Amendment A2 to examples/run1-toml/RULEBOOK.md, ten changes drawn from diff-report.md after the stress test, set out where the match had to be exact and where a difference was accepted.

**Required behavior**
- Defects in the Python code are reproduced bug-for-bug under a BUG(port): <repro> marker. Parity asserts the faulty output, and fixes are post-parity.
- Where a Python index access can raise IndexError, the port either throws after a bounds check or carries a marker; returning undefined silently counts as a defect.
- Encoder-side ValueError and TypeError become Error and TypeError with byte-identical messages, since messages are part of the parity surface.
- Non-finite floats print as exactly nan, inf or -inf, and a TODO is not permitted in their place.
- A null inside an inline table is emitted and never skipped.

**Accepted and parity-normalized differences**
- Exponent-form divergences such as 1e-05 vs 0.00001 are accepted with a marker.
- Int/float dispatch uses Number.isInteger, not isSafeInteger, and integral floats lose their ".0".
- A null that reaches dump_value renders as "null" where Python prints "None".

The naming rules serve the same goal. toml/<name>.py maps to src/<name>.ts and toml/__init__.py to src/index.ts, and every function, class, method and parameter keeps its exact Python name, snake_case included, on the reasoning that parity debugging beats TypeScript style.